**Briefing: a Code w/ Claude 2026 session on financial crime**

"Fighting financial crime with Claude Cowork" was one of the sessions at Code w/ Claude 2026. Its page on claude.com describes the subject in one line: "Leveraging Claude Cowork to optimize high-stakes workflows and fight financial crime." The product at the center of the session was therefore Claude Cowork, and the two stated aims were optimizing workflows where the stakes are high and fighting financial crime.

The session description lists four topics:

- **In-house MCPs.** MCP stands for Model Context Protocol, a standard for connecting AI applications to tools and data.
- **MCP gateways.** This was the second of the two topics that concerned MCP.
- **Evals.** The word is short for evaluations, meaning tests of how well an AI system performs.
- **Deploying critical workflows in production for analyst teams.** This topic names analyst teams as the people whom the deployed workflows serve.

A recording of the session is offered on its claude.com page through a "Watch recording" link. The page is at https://claude.com/code-with-claude/session/ldn-ext-fighting-financial-crime-with-claude-cowork.